"I started a brand-new session, so why can't the script see my drive?" Daniel, a payroll analyst, had mapped a network share after lunch and then opened a fresh session in Claude Desktop on third-party (3P) on Windows. The agent opened his CSV files without trouble, but its shell commands could not reach them.

A new session does not necessarily mean a new sandbox. The sandbox, the VM where the agent runs code, can stay running between sessions. It mounts an attached network folder only when the drive was mapped and reachable at sandbox start. A drive mapped while the sandbox is already up is available to file tools but not to shell commands until the sandbox next restarts. In the meantime, Daniel can copy the files to a local folder and run the script against them there.